**Is there any downside to the "You are operating autonomously" system prompt for Claude Fable 5.1? It sounds like a free win.**

It has a trade-off. That autonomy block is Anthropic's suggested system prompt text for keeping Claude Fable 5.1 from stopping early: it says the user isn't watching and tells the model to go ahead with requested work without seeking permission. The same push can also make Claude Fable 5.1 less inclined to ask a clarifying question when a request is ambiguous.

Anthropic advises checking this effect on your own tasks. One way is to run some loosely worded requests typical of your product with and without the block, then judge whether fewer clarifying questions is acceptable for that work.